**Briefing: skill names, pasted commands and suggested commands in Claude Code 2.1.299**

Several changes in Claude Code 2.1.299 concern text that a user reads, pastes or is told to run.

**Skill and command names.** A skill or command is no longer offered if its file or folder name contains hidden characters, direction-changing characters, blank-like characters, `<` or `>`. It stays unavailable until it is renamed. A `name:` field containing such characters is ignored.

**The resume line.** At exit, Claude Code prints a command for resuming the session. That command now identifies the session by its ID, where it used to give the session's name. The stated purpose is that nothing in a session name can run when the line is pasted. For a worktree session, the printed command uses the short flags `-w` and `-r` if the long flags do not fit the terminal. When neither form fits a kept worktree, rows above the command say where to run it.

**Upload errors in `/ultrareview`.** The errors shown when `/ultrareview` can't upload a repository used to suggest this command:

```bash
git add .
```

They have stopped suggesting it, because it could stage or commit untracked files such as `.env`.

**Side questions.** The same release put a time limit on `/btw`, the command for side questions. In a non-interactive session, a question that is still unanswered after 11 minutes returns a timeout error.